Messages are the only kind of resource that Access Transparency events describe today, although the format leaves room for more kinds later. When Anthropic personnel view covered content, the resulting `anthropic_access` activity on the Compliance API Activity Feed gives both the kind and an identifier such as `msg_1234ABCD`. The identifier can also be null. The kind, now always `message`, is in the enum `resource_details.type`, and the identifier is in `resource_details.id`.